**Credential `networking` does not open a host**

The `networking` setting on a Claude Managed Agents (beta) vault credential lists the hosts for which the real secret is swapped in. It grants no network access, so the environment must also allow each host. In a `limited` cloud environment, that means listing it in `allowed_hosts`. This Python SDK call, where `client` is the SDK client, allows one host:

```python
environment = client.beta.environments.create(
    name="support-agent",
    config={
        "type": "cloud",
        "networking": {
            "type": "limited",
            "allowed_hosts": ["help.example.com"],
        },
    },
)
```